When a prospect writes "our system is down," "urgent" or "this week," names a budget or an approved project, or asks about start dates or availability, the message carries a sign of urgency. The same goes for a repeat customer, a named referral, or a deal much larger than the owner's average. For an inquiry that fits the owner's profile, these are the default signals for the Hot bucket, the one that sends it to a human right away, in the speed-to-lead skill of Anthropic's Small Business plugin.